**`confirm` returning false affects the call, not the run**

`confirm` is the function you pass to a computer toolset driver (beta, Claude Python and TypeScript SDKs) to approve or refuse each call. A refusal gives that call an error result, and the run continues. The wording tells Claude both what happened and what to avoid next. For `type`, the text-entry tool, it is:

```text
The user did not grant permission to run 'type'. Do not retry it unless the user asks you to.
```